**Does adding retrieved documents as search results break ZDR?**

*I assumed any feature that returns citations has to keep my text around to point back at it. Is that true for Claude's `search_result` blocks?*

Citing doesn't rule the feature out. Search result content blocks, which let Claude cite your own content with the source and title you supply, are eligible for zero data retention (ZDR). Two conditions come attached. First, restrictions apply to Covered Models, so check whether the model you call falls in that group before counting on ZDR. Second, the endpoint that the status applies to is `/v1/messages` with a `search_results` source. That is the Messages API, where the blocks can go in a user message or in a tool result.